Typing a shell command after `!` at the Claude Code prompt can run it with no sandbox around it. Three other examples behave the same way: a command you've excluded, a command that Claude retries outside the sandbox, and a command Claude runs after sandboxing has failed to start. Each is an exception to Bash sandboxing, which otherwise restricts where Claude's shell commands can write and which network hosts they can reach.